**The `compaction` parameter on a request with `thread`**

Setting `compaction` on a Claude Messages API request that also has `thread` returns a 400. So does sending a `compaction` block with the `compact-2026-09-04` beta header on such a request. Message threads (beta header `message-threads-2026-08-12`) keep a conversation on the server and support no compaction, on demand or otherwise. The alternative is done in application code: write a summary, then send it as an ordinary message in a new request with `system`, `tools` and this field:

```json
"thread": {"type": "create"}
```